Sizing a cluster for the Claude apps gateway, Anil divides his expected traffic by the CPU per request that he measured in a load test and arrives at a replica count. The test ran with `load_test_mode`, the `gateway.yaml` block that returns canned replies without calling a model provider and needs Claude Code v2.1.282 or later.

His CPU figure is only an estimate, and it reads lower than production. In this mode no model request goes to the provider, whereas a production gateway also encrypts its traffic to the provider. The gateway version matters too, because before v2.1.283 the estimate reads much lower. Anil should check which version his test replicas ran before trusting the number.

The way to settle the count is a small pilot against the real provider, which confirms whether the replicas he planned are enough.